# Troubleshooting: reading fields fails after a structured outputs call in PHP

**Symptom.** Code using the Claude PHP SDK requests JSON outputs, the structured outputs feature that has Claude answer in JSON matching a schema. It reads a property directly from `$message->parsedOutput()`, and the value turns out not to be the expected object.

**Cause.** `parsedOutput()` has more than one kind of return value. Success gives an instance of your model class. A parsing failure gives `null` or an error array. A check for `null` alone therefore misses the array case.

**Fix.** Narrow the value with `instanceof` before touching any field:

```php
use Anthropic\Lib\Concerns\StructuredOutputModelTrait;
use Anthropic\Lib\Contracts\StructuredOutputModel;

class Review implements StructuredOutputModel
{
    use StructuredOutputModelTrait;

    public string $summary;
    public bool $recommends;
}

$client = new Client();

$message = $client->messages->create(
    maxTokens: 1024,
    messages: [
        ['role' => 'user', 'content' => 'Analyze this review: Quiet fan, easy setup, would buy again.'],
    ],
    model: 'claude-opus-5-6',
    outputConfig: ['format' => Review::class],
);

$review = $message->parsedOutput();
if ($review instanceof Review) {
    var_dump($review->summary);
}
```

**Also confirm the setup.**

- The class needs both pieces: it implements the `StructuredOutputModel` interface from `Anthropic\Lib\Contracts`, and it uses `StructuredOutputModelTrait` from `Anthropic\Lib\Concerns`.
- The `format` key of `outputConfig` receives the class name, written as `Review::class`.
- The PHP 8 property types are what the SDK reads to derive the JSON schema, which it then transforms. In this example, `string $summary` and `bool $recommends` describe the two fields.

When parsing succeeds, `$review` is a typed `Review` object, and the branch guarded by `instanceof` runs.